The outreach-composer skill in Anthropic's Small Business plugin includes a reference called Sequence Patterns, which lays out the structure and cadence of multi-message outreach. It covers four scenarios: cold outreach, warm or referral outreach, post-meeting follow-up, and re-engagement of a quiet customer. One rule sits underneath all four patterns: every message adds something new. The skill's reasoning is that a touch, meaning a single message in the sequence, whose only content is "checking in" teaches the recipient to ignore the sender.